The Graphify plugin for Claude, which explores indexed repositories and their code relationships, lists 24 tools. Fifteen of them are:

```
graphify_find
graphify_find_seeds
graphify_node
graphify_callers
graphify_callees
graphify_references
graphify_imports_exports
graphify_file_neighbors
graphify_expand
graphify_rank_files
graphify_trace
graphify_render_subgraph
graph_stats
query_graph
shortest_path
```

Twelve of these fifteen names begin with the prefix `graphify_`, while `graph_stats`, `query_graph` and `shortest_path` do not.